At an online education company, two colleagues each fill out a form to make Claude repeat a job. The developer who builds the activity report sees one colleague's runs and none of the other's, and wants to know what differs.

The form contents may explain it. A user creates a Claude Code cloud scheduled task, for example, by adding a repository, a GitHub event trigger, or an API trigger in the scheduled task form. Most runs of such tasks do not appear in the Compliance API's remote session list, the listing of cloud sessions available to Claude Enterprise organizations. Cloud runs of Cowork scheduled tasks do appear there.

The developer can ask the second colleague whether the task has a repository or either trigger. If so, missing runs are expected, although the list can return a run that belongs to a project in the new projects experience.